A second-year law student has just been assigned her first housing client at the school's free legal clinic, and she has no idea which laws to look at. Her clinic uses "Claude for Law School Clinics," the legal-clinic plugin in Anthropic's GitHub repository anthropics/claude-for-legal, which includes a skill called `research-start` for this moment.

The skill produces a research roadmap for a legal issue: statutes to check, case law areas to investigate, regulatory frameworks and Westlaw search terms. What she receives comes with a firm limit. The items are leads and frameworks, not authoritative citations, and students are expected to verify and develop everything themselves. She can use the roadmap to decide where to look first, but she still has to confirm each statute and find the cases before relying on any of it.